After installing Anthropic's analytics add-on for her marketing team, Renée needs a short reference card listing what her colleagues can type to start each kind of work.

The Data Analyst plugin in the GitHub repository anthropics/knowledge-work-plugins provides six slash commands, which are commands typed with a leading `/`:

```
/analyze
/explore-data
/write-query
/create-viz
/build-dashboard
/validate
```

On Renée's card, each gets one line. `/analyze` answers data questions, `/explore-data` profiles a dataset, `/write-query` writes SQL, `/create-viz` makes visualizations with Python, `/build-dashboard` builds interactive HTML dashboards, and `/validate` checks an analysis before it is shared. A request follows the command on the same line, as in the README's example `/explore-data users table`.